**Async tools: the test for a request**

"Async tools" applies to a Claude Messages API request that has at least one of these:

- the wait tool, whose name is always `wait`
- a running result, meaning a `tool_result` with `status: "running"`
- a late result, meaning a result that follows an earlier one for the same call

One item is sufficient. Errors whose cause mentions a request that uses async tools, such as `does not support async tools`, rely on this definition.